**Invoiced billing in Linked billing**

Invoiced billing is an arrangement in which Anthropic invoices an organization for its API usage. An organization on this arrangement doesn't buy prepaid credits. The term matters in Linked billing, part of Claude Platform OAuth (in beta on the Claude API), because the billing type of the app developer's own organization changes how its app is published. An app whose developer has invoiced billing skips Anthropic's review.